Timing explains a lot when Claude Tag sessions end after an admin change. If a session ends on the next message it receives, the cause can be a workspace edit that its channel inherits, since such an edit ends no session right away. If a channel's running sessions end in the background, possibly after the API has already responded, the cause can be an edit on the channel, even one made by Set Up Slack Channel. In both cases the edited setting is the guest policy, `guest_policy`, in the Claude Tag API (beta, Claude Enterprise only).